**What Claude can see in Google Docs**

In Google Docs, Claude can see comments and suggestions, but it can't see images. The Google Docs connector lets Claude read and work with those comments and suggestions. When Claude reads a file from Google Drive, it extracts text content only, so pictures embedded in the document are not processed.